**I'm making a customer support bot named Juniper with the Claude Agent SDK. I don't want it to come across as Claude Code. Preset or my own prompt?**

Write your own. An agent that shouldn't present itself as Claude Code has a different identity, and a support bot, a data-analysis assistant or any other domain-specific agent needs its own name, scope and persona. The `claude_code` preset is the Claude Code CLI's system prompt, so it is the wrong base for Juniper.

Pass a custom string as `systemPrompt` in TypeScript or `system_prompt` in Python, and define Juniper's name, scope and persona in it. The Claude Agent SDK will send only that text, which means any tool guidance and safety instructions the bot still needs have to be written into it by you.